Late on a Friday, a junior engineer named Wei thinks he can save a step. His coding assistant is already logged in to the error tracker, so he considers finding that saved login and pasting it into a config file for the scheduled job.

The `skill.md` of the Sentry triage quickstart, in Anthropic's claude-quickstarts repository, rules this out: "Never inspect or copy Claude Code's credential files, and never put a Sentry token in `.env`, the shell environment, or the agent prompt."

Each credential has its own owner. Claude Code owns the Sentry plugin's credential and does not expose it. The vault, where Claude Managed Agents keeps credentials, owns the scheduled agent's credential, and Anthropic refreshes it. Wei's correct route is to run `./agents/setup.sh` and approve access in the browser, which places an `mcp_oauth` credential in the vault.